# Rollback plan for a Claude Tag Bundle rollout (Python SDK)

This rollout attaches the Support tools Bundle, a named set of access for Claude, to one Slack channel and rewords the Bundle's instructions. It uses the Claude Tag API, which is in beta for Claude Enterprise organizations only, with a key that has `write:claude_tag`.

**Forward step: new instructions**

```python
client = anthropic.Anthropic()

bundle = client.beta.organization.claude_tag.bundles.update(
    "capp_011CZkZjLP1cWxj5EtMmdgbq",
    instructions="Look for an open issue before you file one.",
)

print(bundle.instructions)
```

*Undo:* call `update` again with the wording saved before the rollout. Either text must meet the rules for Bundle instructions, and either reaches only sessions started after its update.

**Forward step: the channel attachment**

Attaching creates a Bundle target with a `btgt_` ID, or returns the existing target if the Bundle is already attached in that place.

*Undo:* delete the target. The request needs a pair of IDs, the target's first and the Bundle's `capp_` ID as `bundle_id`:

```python
deleted_target = client.beta.organization.claude_tag.bundles.targets.delete(
    "btgt_011CZkZpBv9yQd6wKhAr8MnU1CZkZwPd5fSj8tMxUr3ZcH",
    bundle_id="capp_011CZkZjLP1cWxj5EtMmdgbq",
)

print(deleted_target.bundle_target_id)
```

A `bundle_target_deleted` response confirms the removal of this target alone. If nobody recorded the `btgt_` ID, look up where the Bundle is attached. That lookup gives the ID and also reveals other attachments through which Claude would retain the access.

**Outside this plan**

Some Bundles can't be changed by the API. For those, both a content edit and its reversal are done in claude.ai, so neither belongs in the script.